# Troubleshooting: a Claude Code message didn't reach its destination

A cross-session message is one that a Claude Code session sends to another session. The errors below concern such messages, plus notifications from a subagent (an agent working apart from the main conversation). They can appear in the CLI, the Desktop app and cloud sessions, which all wrap the same Claude Code CLI.

**Symptom:** `Not confirmed: <name> may still get it` or `Timed out partway: <name> probably didn't get it`

Neither result settles whether delivery happened, as the words "may" and "probably" show. Open the receiving session and look for the message first. Ask Claude to send it again only after that check.

**Symptom:** `that session has not exited, but the connection to it was refused`

The other session is still there, but this attempt to connect to it failed. Ask Claude to try again later.

**Symptom:** `this session signs in with an API key, an auth token, a profile or workload identity, so it can't send under your claude.ai login`

The cause is the way the sending session authenticates. A session that uses any of those four sign-in methods can't send cross-session messages under your claude.ai login.

**Symptom:** `Not sent — there was no way to deliver this notification`, reported by a subagent

The notification didn't go out. Ask Claude to send it from the main conversation instead of from the subagent.